One way to reduce hallucinations in answers about Microsoft technologies is to base those answers on Microsoft's own documentation. A Claude marketplace listing describes a plugin that takes this approach: responses rest on first-party Microsoft content, which the listing says helps prevent hallucinations and gives users accurate, up-to-date technical information. The plugin described in that listing is Microsoft Docs.